Calendar, email and notes tools handle nearly everything a household-admin assistant does; browsing comes up rarely. Its developer tried postponing just three of the web actions until Claude searches for them.

On the Claude API, the browser use toolset is deferred for tool search as a whole. The `defer_loading` field in `configs` defaults to `false` and must resolve to the same value on every enabled member, so marking three and omitting the rest breaks the rule. With the four optional members left disabled, all 27 default members need the setting. This Python snippet builds the entry:

```python
members = """navigate screenshot zoom left_click right_click middle_click
double_click triple_click hover left_click_drag left_mouse_down left_mouse_up
mouse_move scroll scroll_to type key hold_key wait read_page find
get_page_text form_input new_tab list_tabs switch_tab close_tab""".split()

browser = {
    "type": "browser_toolset_20260801",
    "configs": {m: {"defer_loading": True} for m in members},
}
```

Enabling an optional member later means giving it the same value.